`/rooms/content/digital_signage/folders` is the Zoom Rooms Content API path for digital signage content folders. The Rooms reference in the Zoom plugin for Claude (anthropics/knowledge-work-plugins) lists one method on it, `POST`, which adds a folder. An existing folder is addressed as `/rooms/content/digital_signage/folders/{folderId}`, where `GET` fetches it, `PATCH` updates it and `DELETE` removes it. The base URL is `https://api.zoom.us/v2`.

```
POST                 /rooms/content/digital_signage/folders
GET, PATCH, DELETE   /rooms/content/digital_signage/folders/{folderId}
```